**Configuration review: a marketplace allowlist for a Claude Enterprise organization**

*Proposed change:* limit plugin marketplaces in claude.ai to one GitHub repository by adding this entry to `strictKnownMarketplaces` in a settings file on the author's laptop.

```json
{ "source": "github", "repo": "your-org/approved-plugins" }
```

**Comment 1: the key and entry are right.** `strictKnownMarketplaces` is the allowlist and `blockedMarketplaces` is the blocklist. An organization can use either or both, and neither is set by default.

**Comment 2: the location is wrong.** In a settings file on a computer, these keys apply to Claude Code on that computer and not to claude.ai. An Owner has to add them under **Managed settings** at **Organization settings > Claude Code**.

**Comment 3: cover every configuration.** This Enterprise organization uses group configurations, so the list belongs in every group configuration and in the catch-all.

**Comment 4: the description overstates the effect.** Once a list is set, Claude checks each Git repository that someone adds as a marketplace in claude.ai and refuses any that the lists don't permit. A repository on both lists is refused. Some things in claude.ai go unchecked, such as Anthropic-built marketplaces under **Browse Anthropic sources**, marketplaces added before the lists were set or changed, and uploaded plugins. Existing marketplaces will stay in place.

**Comment 5: warn the developers.** Claude Code applies the same lists to its own marketplaces, and Anthropic's official one is included. With only the entry above allowed, a plugin that a member installed in Claude Code from any marketplace the list doesn't permit stops loading. Decide whether to keep the official marketplace before the Owner applies the change.